# How to confirm a Claude model's thinking-off value before calling the Messages API

Thinking is the reasoning Claude does before it answers. On the Messages API you switch it off through `thinking.type`, but the accepted value depends on the model, and some models accept none. The Models API reports what each model allows, so ask it first.

**Step 1. Retrieve the model.** In the Python SDK, call `client.models.retrieve` with the model ID.

**Step 2. Read the thinking types.** When `model.capabilities` is present, `capabilities.thinking.types` carries a `supported` flag for each value.

```python
client = anthropic.Anthropic()

model = client.models.retrieve("claude-haiku-5-5")

if model.capabilities:
    types = model.capabilities.thinking.types
    print("disabled:", types.disabled.supported)
    print("between_tools:", types.between_tools.supported)
```

**Step 3. Send only a supported value.** If you put a value in `thinking.type` whose `supported` flag is `false`, the request comes back with a 400 error.

**Step 4. Check your effort setting.** Effort is the setting you lower for faster or cheaper responses, and it limits thinking-off requests on some models:

- Claude Haiku 5.5 uses `disabled`, and effort has to be `high` or below.
- Claude Opus 5 follows the same rule: `disabled`, no higher than `high` effort.
- Claude Sonnet 5.5 uses `between_tools`, again capped at `high` effort.

The two values behave differently. Under `disabled`, Claude doesn't think at any point in the turn. Under `between_tools`, Claude Sonnet 5.5 skips the up-front reasoning, while its progress updates still arrive as thinking blocks.